During a review, Leila, a site reliability engineer, sees a Terraform plan that proposes an ordinary update to the key details of her company's Anthropic encryption config. The apply then fails, and she wants to know why the plan looked fine.

In the Anthropic Terraform provider, the `provider_config` argument of `anthropic_external_key` holds the KMS provider identity and auth coordinates. It can be changed only while no workspace, active or archived, has the key as its `external_key_id`. Once one does, the plan still shows an update, but the API refuses it and the apply fails. An archived workspace blocks the change just as an active one does.

Two special cases apply. For a Google Cloud key, the provider and `key_name` can never be changed. On Claude Platform on AWS (`platform = "aws"`), a change to `provider_config` replaces the key instead of updating it.